No token in hand, and an agent needs pausing on a self-hosted Claude Managed Agents server? That happens in two situations: the server has no single sign-on, which is its default state, or single sign-on exists but you can't obtain a token. Both have the same answer, which is to authenticate the pause request with the server API key, sent as `x-api-key`. One caution applies where single sign-on is configured: its settings can be such that the server rejects the key.